If one kind of flag keeps appearing on agent-written changes, reviewing every instance is the wrong response; grouping the flags over time and correcting the agentic workflow or the certificate, the conditions changes must pass, removes the cause. Review depth itself should follow a change's blast radius and the agent's confidence, borrowing an existing internal risk or change classification when there is one, while critical paths retain full human review. Both are rules for the promotion policy, the tiered review path described in Anthropic's "How to prepare for AI-driven code modernization projects."